**How to Run an App on Ample Computer from Sign-In to Deletion**

Ample Computer is a plugin for Claude that hosts websites and apps, with Claude doing the hosting work. These steps cover an app's life on the service, as the plugin's marketplace listing describes it.

1. **Sign in.** Use Google, or use a code sent to your email. Your new account starts on the free plan, and you don't need a credit card.
2. **Have Claude deploy the project.** Claude can deploy and host websites, web apps and APIs. The plugin's tools include `ample_deploy` and `ample_execution_get`.
3. **Choose a name.** Claude can give each app a name you will remember, with a link like yourapp.ample.run.
4. **Make changes.** Each time you change the project, Claude can update the hosted version.
5. **Deal with failures.** When a deploy fails, Ample Computer passes three things to Claude: what went wrong, who needs to fix it and how to fix it. Claude can read two kinds of logs, the build logs and the app logs.
6. **Review what you have.** Claude can list your apps and check an individual one. The tools `ample_app_list` and `ample_app_get` belong to the plugin's app family.
7. **Rename or remove an app.** Claude can rename an app or delete it, and the remaining app tools are `ample_app_rename` and `ample_app_delete`.

Listing, checking, renaming and deleting are the four app management actions that the listing names, and there are four tools whose names begin with `ample_app_`.